**`user_profile_id` in a revoke call**

`user_profile_id` takes the customer's `uprof_…` ID and replaces `connection_id` in a POST to `https://auth.claude.com/v1/oauth/revoke`. Instead of ending one Linked billing connection, the request ends every connection that your app has on that user profile. A connection that the customer created after you saved your IDs is ended too. The endpoint belongs to Claude Platform OAuth, a beta service.

```json
{
  "user_profile_id": "uprof_01HV9Z",
  "client_id": "clid_01ABcDeFgHiJkLmNoPqRsTuV",
  "client_assertion_type": "urn:ietf:params:oauth:client-assertion-type:jwt-bearer",
  "client_assertion": "YOUR_CLIENT_ASSERTION_JWT"
}
```